If a comment on the Security posture page in claude.ai has been reworded or is gone, its author is not the only person who could be responsible, and an Owner is not the only alternative. Clearing an attestation removes its comment permanently, whoever performs the clear. Other members' comments can also be replaced or deleted directly. The custom role setting that allows all of this is **Can manage**, in the **Security posture** row of the **Admin permissions** tab.